A software tester messages her company's Claude administrator to say she thinks she is close to her spending cap. The administrator searches the charts of total company spend, but he wants to see her amount and her cap side by side.

The Usage page shows that pairing. It is located in Organization settings of a Claude Enterprise account, separate from Analytics, and it lists members' spend next to their spend limits. The administrator opens Organization settings, goes to the Usage page, and finds the tester to compare what she has spent with her limit. If he decides that the limit needs adjusting, he needs the Owner or Primary Owner role, since those roles can change spend controls in an organization on usage-based billing. The page also helps set a baseline before moving to unified Claude.